**Does staff turnover or a scope change break the link?**

Neither one unlinks the customer. If the Admin who clicked **Link and authorize** moves on, the app stays connected, because ownership rests with the whole Claude organization. If the customer goes through approval a second time with other scopes, the earlier link is replaced by a new one and no email goes out. Both behaviors belong to the Linked billing connection, part of the Claude Platform OAuth beta.